**Q: What are `delegation_count` and `remote_compute_job_count`? I saw them in a Claude Science usage response and guessed that "delegation" means one colleague passing work to another.**

A delegation here is a handoff to a specialized agent, not to a coworker. `delegation_count` is the number of those handoffs in Claude Science sessions. `remote_compute_job_count` is the number of remote compute jobs launched from Claude Science sessions.

Both are per-member fields in the `science_metrics` object of the Claude Enterprise Admin API, which is available on Enterprise plans only:

```
GET /v1/organizations/analytics/users
```

Use of the Claude Science plugin in Claude adds to counts of active members, sessions and skills. Other counts cover only the standalone Claude Science app, so read these two fields with that limit in mind.